**Reading a data retention error from a Legacy ZDR workspace**

A data retention error on a Covered Model request from a Legacy zero data retention workspace in an internal use organization can mean the organization has no exemption. It can also mean the chosen model isn't supported by the exemption, since both cases fail alike. Covered Models are those requiring data retention. On Claude Platform, Claude Platform on AWS and Claude Models on Google Cloud (Anthropic managed), a supported model's request going through confirms the data retention exemption, which companies can obtain through the beta Enterprise Frontier Safeguards application.